Customers of a survey-analysis product get their credits back whenever an agent job "dies". The finance lead notices refunds going out for reports that were delivered in full.

The refund rule fires on `session.status_terminated`, a Claude Managed Agents event whose name sounds worse than its meaning. It says that the session ended and is irreversibly unusable, and it is emitted on completion or on error. A job that finished cleanly and a job that failed can both end with it, so the event alone is no evidence of failure.

What the event does establish is finality: that session cannot be used again, and a follow-up question needs a new session. To decide on a refund, the developer has to look at other evidence, for example whether the report was produced and whether `session.error`, the event for an error during processing, appears in the list from `GET /v1/sessions/{id}/events`.